Swagger, according to its listing in the Claude marketplace on claude.com, can generate APIs from natural language. The listing names two further abilities alongside that one. Swagger can explore and search a user's API library with full context, and it can validate specifications against organizational governance policies, meaning that it checks an API specification against the policies of the user's organization.